`CLAUDE_CODE_PROCESS_WRAPPER` names a launcher script that Claude Code applies to every nested self-spawn, meaning a process that Claude Code starts from its own binary while already running under the launcher. The script therefore has to tolerate being invoked from inside itself. If it acquires an exclusive resource, it must detect that it already holds that resource. The variable requires Claude Code v2.1.208 or later and is ignored on Windows.